**The `container` object when resuming from `pause_turn`**

The `container` object in a Claude Messages API request needs two entries when it continues an Agent Skill operation that stopped with `pause_turn` (the API's pause of a long-running operation): the `skills` list and the `id` from the paused response. Leaving out `id` sends the request to a new container, and files made earlier in the turn are lost. In the Anthropic Python SDK, with `response` as the paused response:

```python
container = {
    "id": response.container.id,
    "skills": [
        {
            "type": "custom",
            "skill_id": "skill_01AbCdEfGhIjKlMnOpQrStUv",
            "version": "latest",
        }
    ],
}
```